Satellite tiles take minutes to process, so a Python mapping agent replies to those tool calls with "still running" and sends the imagery summary later. To try server-side `fallbacks`, a beta feature, its developer changed the request to `client.beta.messages.create`. The annotations still name the non-beta types, and he wants the right replacements.

His loop uses async tools on the Claude Messages API, and the Python SDK's beta types support them, with `status` on tool results and the wait tool included. Four types, all from `anthropic.types.beta`, replace `ToolUnionParam`, `MessageParam`, `ToolResultBlockParam` and `ContentBlock`:

```python
from anthropic.types.beta import (
    BetaContentBlock,
    BetaMessageParam,
    BetaToolResultBlockParam,
    BetaToolUnionParam,
)

tools: list[BetaToolUnionParam] = [
    {"type": "wait_20261101", "name": "wait", "max_wait_seconds": 600},
]
messages: list[BetaMessageParam] = []
```

The request also sends the beta feature's own header. Async tools alone require neither that header nor the beta call.